**My script uploads plugins through the Claude Enterprise Plugins API. When Create Plugin fails, where is the machine-readable reason?**

Read `error.details.error_code` in the response body. Create Plugin (`POST /v1/organizations/plugins`) puts its endpoint-specific codes there, such as `plugin_name_taken`, `skill_name_taken` or `registration_pending`. The HTTP status alone is not enough, because several codes share one: both name conflicts return 409, and three different codes return 400.

Your handler should also cover failures outside that list, since this endpoint, like any method, can return the API's general HTTP errors. The Plugins API is available to Claude Enterprise organizations only. Claude Platform (Claude Console) organizations and organizations with HIPAA readiness enabled cannot use it.